**Q: Weird one. Our first Claude API federation exchange works, but the retry with the identical JWT gets a 401. The token hasn't expired, so it should be reusable, right?**

Not if it carries a `jti` claim. In Workload Identity Federation, the JWT you send to `POST /v1/oauth/token` is called the assertion, and an assertion with a `jti` claim can be exchanged only once. The second exchange of the same JWT is a replay and fails. Two common causes are a retry loop that resends the token and a refresh that rereads a token that has not rotated. To confirm, check the authentication history page in the Claude Console, where these attempts show the reason `jti_reused`. Fix it by minting a fresh assertion for every exchange.